**Cheat sheet: which ID goes first? Argument order in the Claude Managed Agents Ruby SDK**

Several beta Managed Agents calls in Ruby involve a parent and a child: a vault (a store of credentials) and a credential inside it, or a session and a resource mounted on it. The position of each ID depends on the call.

| Call | Positional argument | Parent passed as keyword |
|---|---|---|
| `client.beta.vaults.create` | none | none |
| `client.beta.vaults.archive` | `vault.id` | none |
| `client.beta.vaults.credentials.create` | `vault.id` | none |
| `client.beta.vaults.credentials.update` | `credential.id` | `vault_id: vault.id` |
| `client.beta.sessions.resources.list` | `session.id` | none |
| `client.beta.sessions.resources.update` | the resource ID | `session_id: session.id` |

The first four rows share the `client.beta.vaults` namespace: `create` makes a vault, `archive` archives it, `credentials.create` adds a credential, and `credentials.update` rotates one. The vault ID moves between the last two. It leads the argument list when a credential is added, and it becomes the `vault_id:` keyword when a credential is updated, because the credential ID then takes the first place.

Updating a session resource follows the same pattern as updating a credential. Swapping the GitHub token of a repository that is already mounted starts by listing the session's resources to learn the resource ID:

```ruby
listed = client.beta.sessions.resources.list(session.id)
repo_resource_id = listed.data.first.id

client.beta.sessions.resources.update(
  repo_resource_id,
  session_id: session.id,
  authorization_token: "ghp_your_new_github_token"
)
```

Here `session.id` is positional for `list` and a keyword for `update`. `listed.data.first` fits a session whose first listed entry is the repository. A memory store entry in the same list has no `id`.